**`client.messages.create()` is the same call with OpenTelemetry tracing**

`client.messages.create(...)` and your other Anthropic SDK calls keep their current form when you add OpenTelemetry. The SDK picks up the tracer provider that your application registers, which is the OpenTelemetry object that creates spans and passes them to your exporter. Timing is the one requirement: finish the registration before the first call you want traced. In Python, where `provider` is your configured tracer provider:

```python
trace.set_tracer_provider(provider)  # first

client = Anthropic()
message = client.messages.create(    # unchanged
    model="claude-opus-5-6",
    max_tokens=1024,
    messages=[{"role": "user", "content": "Hello, Claude"}],
)
```